# True or false: five claims about structured outputs on Claude Haiku 4.5

Each claim concerns Claude API requests that send a JSON schema to Claude Haiku 4.5 (`claude-haiku-4-5-20251001`). The answers extend to Claude Mythos Preview and every model numbered 5.5 or lower. A grammar is the compiled, cached form of a schema.

**1. "Fixing a typo in a `description` throws away the cached grammar."**
False. An edit confined to `description` fields leaves the cache intact. A change to the schema's structure is what invalidates it.

**2. "The schema also constrains thinking."**
False. On Claude 5.5 and earlier models, grammar state starts over at each section of the response, which keeps thinking outside the schema.

**3. "With `fallbacks: "default"`, my schema request could land on a model later than Claude 5.5."**
False. That setting doesn't move the request to a later model, and a model alias doesn't either. The request crosses over only when the later model is named in `model` or in a `fallbacks` entry of server-side fallback.

**4. "The note on leaving room for twice the output was written for other models."**
True. In Anthropic's troubleshooting for cut-off JSON, that note describes only models later than Claude 5.5. So do the note on output that the response doesn't return and the note on stopping before the limit.

**5. "The notes on strict tool inputs in the streaming guidance tell me what my stream will contain."**
False. Strict tools are those with `strict: true`. The notes about their inputs, both for streaming messages and for fine-grained tool streaming, cover only models later than Claude 5.5, and Claude Haiku 4.5 isn't one of them.